To stop fast mode from carrying over between Claude Code sessions, so that users must run `/fast` anew each time, add this key to any settings file:

```json
{
  "fastModePerSessionOptIn": true
}
```

Where the key is placed matters. If it comes from managed settings, an interactive terminal session is the only place that accepts `/fast on`. Cloud sessions, the VS Code extension, non-interactive mode and every other surface refuse the command and say the organization has disabled fast mode.